**I'm building a small settings screen with the TypeScript Agent SDK and want to show who's signed in. Which details about the account can I get, and can I tell whether we're going through Bedrock?**

The type you want is `AccountInfo`, which describes the account of the authenticated user. It has six fields, all of them strings and all optional:

```typescript
type AccountInfo = {
  email?: string;
  organization?: string;
  subscriptionType?: string;
  tokenSource?: string;
  apiKeySource?: string;
  apiProvider?: string;
};
```

For the Bedrock question, read `apiProvider`. It names the API backend in use, with values such as `"firstParty"` or `"bedrock"`. Since none of the six fields is guaranteed, write the screen so that it still renders when `email`, `organization` or any other value is missing.